**Q: I thought shared skills always stay off until I enable them. Why was one already active in my Claude Enterprise account?**

On Claude Enterprise plans, shared skills don't always start off. When a colleague shares a skill directly with you and it passes Anthropic's automated checks, it can arrive already turned on. You'll see a notice about it with two choices: "Turn off" and "View."

Its state can also change afterward. If the skill is modified later, it may turn off until you review it and turn it back on yourself. Arriving already turned on is limited to Enterprise. On a Team plan, skills in the Shared with you section of your skills list stay off until you toggle them on.